A recipe app's backend team has been wrapping each Claude call in home-made logging and would like to send traces to the monitoring service it already uses. Before switching, the team asks who ends up holding the trace data.

OpenTelemetry export for `/v1/messages` on the Claude API fits this goal. It is eligible for zero data retention (ZDR, Legacy and EFS), with a condition: each span, or trace record, has the same ZDR eligibility as the feature that produced it. The export is not HIPAA eligible, although HIPAA organizations can export metadata.

Spans from the SDK travel straight from the team's environment to its exporter. Once delivered, the data sits with the chosen service, outside Anthropic, and that service's retention and access controls apply. The team should set retention there.